Optimizing for speed, for reasoning power or for a balance between the two is why Asana uses different Claude models in its various subagents, according to Chief Product Officer Arnab Bose. Above the subagents sits a top-level coordinating agent, which Bose considers the most important one and where Claude's reasoning about nuanced, context-rich work set it apart in Asana's evaluation. This multi-agent design is the architecture of Asana AI Teammates, a product launched on Claude Opus 4.6.